Captions should sound like the owner throughout a batch, so Claude returns to the business's voice profile ahead of every caption it writes. Phrases on the owner's never-do list stay out; for Ray Okonkwo of the sample HVAC company Okonkwo Mechanical, those include "reach out," "we're excited" and "solutions." Email is handled as plain text and involves no Canva work. The profile lives in `shared/voice-profile.md`, and these practices are shown in the worked example of the social-content-engine skill in Anthropic's small-business plugin.